**Why can't I import `BatchCreateParams` from `com.anthropic.models.messages`?**

*I figured Claude's Batch API types would be right next to `MessageCreateParams` in the Java SDK, but the compiler says otherwise. I even have a wildcard import on that package.*

They are one level deeper. The Anthropic Java SDK keeps its Batch API types in `com.anthropic.models.messages.batches`, and a Java wildcard import of the parent package does not reach into subpackages. That package holds `BatchCreateParams`, `MessageBatch`, `BatchResultsParams` and `MessageBatchIndividualResponse`.

```java
import com.anthropic.models.messages.batches.BatchCreateParams;
import com.anthropic.models.messages.batches.BatchResultsParams;
import com.anthropic.models.messages.batches.MessageBatch;
import com.anthropic.models.messages.batches.MessageBatchIndividualResponse;
```

Add the `.batches` segment to the import prefix and those four names resolve.